**Q: Got a template for a Claude prompt that mixes variable inputs with output requirements?**

Claude Academy's Claude with Amazon Bedrock course has one for meal plans. It states the task, lists the inputs as placeholders to fill in, and ends with a numbered list of quality guidelines, which are qualities the output should have:

```text
Generate a one-day meal plan for an athlete that meets their dietary restrictions.

- Height: {prompt_inputs["height"]}
- Weight: {prompt_inputs["weight"]}
- Goal: {prompt_inputs["goal"]}
- Dietary restrictions: {prompt_inputs["restrictions"]}

Guidelines:
1. Include accurate daily calorie amount
2. Show protein, fat, and carb amounts
3. Specify when to eat each meal
4. Use only foods that fit restrictions
5. List all portion sizes in grams
6. Keep budget-friendly if mentioned
```

The four placeholders carry the athlete's height, weight, goal and restrictions. The six guidelines tell Claude what the finished plan must contain.